Client secrets via HTTP Basic authentication are one of two options that SEP-1046, a Model Context Protocol (MCP) proposal created on 2025-07-23, permitted for the OAuth client credentials flow in machine-to-machine scenarios. SEP-1046 allowed them for maximum compatibility with existing systems. They are not the preferred choice, however: the proposal marked JWT Assertions as per RFC 7523 as RECOMMENDED. Because SEP-1046 is preserved in its Final form, the current MCP specification and its changelog decide what applies now.